A live sports commentary tool calls `claude-opus-4-8` and asks for quicker output. Since November 30, 2026, those calls have returned errors, while a nightly summary job on the same model works as before.

The two jobs differ in one parameter. Fast mode, requested with `speed: "fast"`, was removed for Claude Opus 4.8 on that date. The model is still available, but a request that pairs `claude-opus-4-8` with `speed: "fast"` gets an error.

There are two ways out:

- **Stay on Claude Opus 4.8:** delete `speed` from requests to that model.
- **Keep fast mode:** migrate to Claude Opus 5.5 and leave `speed: "fast"` in place.

If the commentary depends on fast mode, the second route fits. The nightly job sends no `speed` value, so this removal doesn't touch it.